A self-employed US electrician, Gloria, projects USD 80,000 in profit for the full year and wants to see how the tax on working for herself is figured.

In Anthropic's Small Business plugin, the tax-season-organizer skill covers this in the first two steps of its quarterly estimate. Both use annualized net profit, meaning the projected full-year figure:

```
SE tax = annualized net profit × 0.9235 × 0.153
Adjusted net = annualized net profit − (SE tax / 2)
```

SE tax is self-employment tax. The skill halves it because the deductible half offsets income. With Gloria's numbers, SE tax is USD 80,000 × 0.9235 × 0.153, or USD 11,303.64. Half of that is USD 5,651.82, which leaves an adjusted net of USD 74,348.18. These figures are prep material for her accountant rather than tax advice.